A California lawyer notices that the elements in her draft chart are worded differently from the jury instruction she expects the judge to give. She needs to know which version to trust and where the chart's list came from.

The notice that the `/claim-chart` skill requires at the top of every output answers both questions. The skill is part of the litigation-legal plugin in Anthropic's repository anthropics/claude-for-legal. Its notice says the elements listed come from pattern jury instructions, the Restatement, or the claim language as parsed.

The notice then says that the controlling authority in the user's jurisdiction may differ and always controls. It names CACI, NYPJI, the circuit's pattern charge, the governing statute, and a Markman order (a court's ruling construing patent claim terms). If CACI, the California pattern instructions, controls her claim, she follows it over the chart's list.